**I wrote a prompt that sorts support tickets with Claude, and it looks right when I read it over. Can I just ship it?**

Not yet. Reading a prompt tells you little about how it performs. For a Claude ticket routing prompt (one that assigns each support ticket an intent label such as `Order Tracking` or `Refund/Exchange`), it is hard to know how well it works until you deploy it in a test production setting and run evaluations. Prompting often takes rounds of testing and optimization before the result is production ready. Wrap the Claude API call in a function, run that function on test cases whose correct intent you already know, and revise the prompt based on what the measurements show.